**Fetching one MCP prompt with its variables filled in (Python)**

When a Python client needs the finished messages of a particular prompt on a Model Context Protocol (MCP) server, it sends two things through its session: the name of the prompt and a dictionary of string keys and string values for the variables. The messages come back in the result's `messages` attribute, which is what the client returns to its caller. The client method that does this is `get_prompt`:

```python
async def get_prompt(self, prompt_name, args: dict[str, str]):
    result = await self.session().get_prompt(prompt_name, args)
    return result.messages
```